**Q: Is there a way to make Claude aware that a long Python cell will be cut off, so it can plan for that?**

Yes: use `code_execution_20260521`. In programmatic tool calling, where code in the Claude API's code execution sandbox calls your request's other tools, each Python cell has a 90-second wall-clock limit. The tool description of `code_execution_20260521` tells Claude about that limit, so Claude can budget long-running cells. The description is the difference from `code_execution_20260120`, since the two versions share the same runtime. In the Python SDK:

```python
tools=[{"type": "code_execution_20260521", "name": "code_execution"}]
```

On Claude Haiku 4.5, programmatic tool calling isn't available, so this version behaves like `code_execution_20250825` there.